**Q: Env vars and secrets for Claude project threads in the cloud. How?**

Set them in the cloud environment. Configuring that environment lets you give the cloud threads of a Claude project both environment variables and network secrets. A cloud thread is a task that Claude runs from the project conversation as a Claude Code cloud session, and it keeps going after you close your laptop.

This answer covers cloud threads specifically. A thread can also run on your own computer if you let Claude do that, and such a thread isn't a cloud session. Projects are in public beta on Pro, Max, Ultra, Team, and Enterprise plans.